Hannah Okafor maintains the tooling for a university research lab. One skill the lab created last term may no longer be needed, and she wants to look it up on its own before getting rid of it.

Both steps go through the same address in the Claude API's beta Skills API: the path for one skill, `/v1/skills/{skill_id}`, where `{skill_id}` is replaced by that skill's identifier. A GET request to it is Get Skill, which retrieves the skill. A DELETE request to it is Delete Skill, which removes it.

```
GET    /v1/skills/{skill_id}
DELETE /v1/skills/{skill_id}
```

Since the path is identical and only the method differs, Hannah fills in the ID once, sends GET to check that she has the right skill, and switches the method to DELETE when she decides to remove it.